A ski-rental chatbot serves many resorts, and its developer wrote a shortcut for walking through their records: a batch smaller than requested is taken as the last one. Some resorts never appear in the output.

The records are Claude Platform user profiles, one per end customer, and the shortcut misreads how their list ends. A list response might contain fewer profiles than `limit`, or no profiles at all, while more pages remain. Page size therefore can't serve as the stopping rule.

The end marker is `next_page`. After each response, process whatever profiles came back, even if there are none, and check that field. When `next_page` is `null`, the list is finished; otherwise request another page. The same rule applies when the list is filtered with `enforcement_status[]=restricted` and `enforcement_status[]=banned` to find resorts that Anthropic has restricted or banned.